**Newbie here. I copied a TypeScript helper that retries `sessions.retrieve()` ten times and then always archives. Do I need anything after the loop?**

You need one more status check, because the loop can run out of attempts while the Claude Managed Agents session is still `running`. The complete pattern in the TypeScript SDK is:

```ts
let s
for (let i = 0; i < 10; i++) {
  s = await client.beta.sessions.retrieve(session.id)
  if (s.status !== 'running') break
  await new Promise(r => setTimeout(r, 200))
}
if (s?.status !== 'running') {
  await client.beta.sessions.archive(session.id)
}
```

Ten attempts spaced 200 ms apart give the status 2 seconds to catch up with the stream's `session.status_idle` event. A session that is still `running` after that shouldn't be archived: let it settle or escalate it. With a workflow run open on the session, passing this check is still not enough.